**Question:** I've started two companies the old way and I'm short on time. Before I spend 85 minutes on "The Founder's Playbook: Building an AI-Native Startup," what does it actually cover for each stage?

**Answer:** The claude.com guide examines three things for each of its four stages, which are Idea, MVP (minimum viable product), Launch, and Scale. First, it describes what the stage looks like when AI is core to a company's technical and organizational development. Second, it addresses what the right tools are for that phase. Third, it looks at how founders who use those tools are compressing timelines. The first of these covers how the organization develops as well as how the technology does.